A teaching assistant, Rafael, prepares a Claude Code project for a programming course. To stop Claude from looking up answers, he wrote a permission rule that denies searches containing a phrase: `WebSearch(homework solution)`. The searches go through anyway.

Permission checks in Claude Code don't match deny or ask rules of the form `WebSearch(some words)`, so his rule has no effect on the searches. Claude Code 2.1.359 (January 5, 2027) added a startup warning for such rules, which tells him about the problem when a session begins. The fix is the plain rule with no parentheses:

```
WebSearch
```

This form covers every search, not only those with certain words. As a deny rule it blocks all web searches in Rafael's project, and as an ask rule it puts all of them behind a prompt.